Claude Fable 5 shows improvement over Claude Opus 4.8 in enterprise workflows. On this kind of work, Claude Fable 5 follows instructions, stays within the scope it was given, and produces output of professional grade. The areas covered include financial analysis, spreadsheets, slides, and documents.